"Log out of all devices," found in Claude under Settings > Account, is the first step when you don't recognize activity on your saved logins, the website credentials Claude uses to sign in for you. Afterward, Claude asks before using any login set to "Always allow," the mode that normally lets it sign in without asking. Next, remove the login, and then change your password on that site. Saved logins are in beta and rolling out gradually on Pro, Max, and Ultra plans in the US.